Marking an end customer as eligible for Enterprise Frontier Safeguards (EFS) without consulting Anthropic's eligibility list is possible under specific conditions. The customer must have a direct agreement with the platform and must satisfy the platform's own eligibility criteria, which Anthropic must have approved in writing. Those written criteria get applied before anything else, and the platform keeps a record of them along with the date and the outcome. A customer who fails them is then checked against Anthropic's list too.